Single-request middleware, an interceptor attached to one call without changing the client, is placed after the client's own middleware in all Anthropic SDKs apart from C#. The client's middleware therefore wraps it. In the Python example, the order is logging "before", timing "before", timing "after", logging "after". `with_middleware()` returns a copy that shares the client's HTTP client, so don't close the copy.

```python
from anthropic import Anthropic

def logging_middleware(request, call_next):
    print("logging before")
    response = call_next(request)
    print("logging after")
    return response

def timing_middleware(request, call_next):
    print("timing before")
    response = call_next(request)
    print("timing after")
    return response

client = Anthropic(middleware=[logging_middleware])

message = client.with_middleware(timing_middleware).messages.create(
    model="claude-opus-5-6",
    max_tokens=1024,
    messages=[{"role": "user", "content": "Hello, Claude"}],
)
```